Members of a coworking space ask a chat helper about booking rooms and printer credits. All answers come from one house guide PDF, which the developer's code re-encodes into a long string and packs into every call.

That approach is base64, where the encoded PDF data travels inside the request itself. It suits a PDF on a local system or without a URL. For a document used repeatedly, or when encoding overhead should be avoided, the Files API is the better choice on the Claude API. The guide is uploaded, and messages point to it by `file_id`:

```python
{"type": "document", "source": {"type": "file", "file_id": file_upload.id}}
```

Platform decides what is possible. Amazon Bedrock and Claude Models on Google Cloud (Google managed) take base64 sources only, and on Microsoft Foundry `file_id` sources need a Hosted on Anthropic deployment.